A response that opens with thinking blocks (the model's reasoning) ahead of the answer text can break code written for Claude Haiku 4.5, Anthropic warns. The cause is adaptive thinking, which works with the effort parameter and is active without being requested because it is on by default. The model that behaves this way is Claude Haiku 5.5, ID `claude-haiku-5-5`.